The non-beta user profiles namespace in Anthropic's SDKs and CLI is the one to call for `enforcement_status` and `enforcement_actions`, the fields showing restrictions and bans on a Claude Platform user profile. Some releases of the beta namespace add a user profiles beta to the `anthropic-beta` header on their own, which drops both fields.

| Language | Call | Avoid |
| --- | --- | --- |
| Python | `client.user_profiles` | `client.beta.user_profiles` |
| TypeScript | `client.userProfiles` | `client.beta.userProfiles` |
| C#, Go | `client.UserProfiles` | `client.Beta.UserProfiles` |
| Java | `client.userProfiles()` | `client.beta().userProfiles()` |
| PHP | `$client->userProfiles` | `$client->beta->userProfiles` |
| Rust | `client.user_profiles()` | `client.beta().user_profiles()` |
| CLI | `ant user-profiles` | `ant beta:user-profiles` |